The Streaming Skills Plugin is an entry in the Claude plugin marketplace on claude.com. It provides skills for developers who build streaming applications, and its coverage spans the client libraries for Kafka and Flink as well as Schema Registry. The listing describes it as "Skills for streaming application developers, covering Kafka and Flink client libraries and Schema Registry" and offers an Add to Claude link.